# Troubleshooting: the MCP Inspector prints `auth_required` after login succeeded

**Symptom.** You test an OAuth-protected Model Context Protocol (MCP) server with the MCP Inspector. The login completes, yet the command prints `auth_required`.

**Meaning.** The MCP server refused the new token. The Inspector shows this message for both `401` and `403`, so send the token yourself to learn the status:

```bash
curl -i -X POST http://localhost:3000/mcp -H "Content-Type: application/json" -H "Authorization: Bearer <token>"
```

**Every token gets `401`.** Decode a test token and check the following:

- `iss` is exactly the issuer your server is configured with (`ISSUER` in the example servers of MCP's authorization guide).
- `aud` contains exactly the expected audience, which is `http://localhost:3000/mcp` in those examples.
- The clocks of the MCP server and the authorization server agree.

A token that is not a JWT is opaque and needs opaque-token handling instead.

**Every token gets `403` with `insufficient_scope`.** The `scope` claim lacks the required scope, `mcp:tools` in the examples. Some authorization servers put scopes in a claim such as `scp`, or send an array rather than a string, so adjust the code that reads the claim. That same code should expand a short scope name into the full name clients request.

**Every token gets `403` with no such error.** The `Host` or `Origin` header may have been refused. A refused `Host` produces `421` from the MCP Python SDK and `400` from ASP.NET Core.

**Still failing after the fix.** The Inspector remembers tokens and client details from earlier runs. Add `--relogin` to throw them away.